Manual writing tasks took 65% less time and follow-up clarifications dropped by 60% after a major US accounting firm put Claude to work through Amazon Bedrock. Those figures appear in "Building AI agents for startups," Anthropic's November 2025 article, as an example of repetitive work being reduced. The firm was Armanino, which Anthropic ranks among the largest accounting firms in the country.